Use the SDK middleware to handle fallbacks when an application runs on Claude Platform on AWS. The reason is that the server-side alternative is not verified there: its docs page leaves that platform unnamed. Microsoft Foundry, Vertex AI and Amazon Bedrock lack the server-side alternative outright. Only the first-party Claude API is confirmed to accept it, in beta, under the name `fallbacks`.